**Q: We control which apps may run on our Windows PCs. Did the signature on Claude Desktop change, and do I have to touch our allow rules?**

It depends on how the rules identify Claude. Claude Desktop v2.37337.1 (2026-10-13) changed the certificate that signs the Windows app and its installer to a renewed one from the same publisher. Rules that allow Claude by publisher were unaffected and needed no edit. Rules that pin the certificate itself need the new certificate. Add it beside the old one instead of swapping the old one out.